**Measuring how much output went to reasoning**

The thinking text that a Claude Messages API response returns may be a summary, shorter than the reasoning the model actually generated, so its length is a poor guide to how many tokens that reasoning took. The response reports the raw amount separately, thinking-block delimiter tokens included, with a possible small deviation from the exact generation count. The number starts at a default of 0 and never goes below 0. To read it, open the `usage` object, check that `output_tokens_details` is not null, and take the `thinking_tokens` field.